`reset_circuit_breaker` is an optional boolean or null on the `inference_hooks_config_updated` activity, returned by `GET /v1/compliance/activities` in the Claude Compliance API. It records whether that update carried an explicit request to clear the Inference hooks circuit breaker. Without such a request, a tripped breaker survives configuration updates, with one exception: it also clears whenever an update enables enforcement.